Ngozi administers the API gateway in front of her company's Model Context Protocol (MCP) servers. All traffic hits one URL by POST, so she wrote a plugin that opens each JSON body to see what is being called before routing or logging it.

The Streamable HTTP transport, revision 2026-07-28, provides request metadata for her case. It copies selected JSON-RPC body fields into HTTP headers, so load balancers, gateways and observability tooling can route and inspect a request with no body parsing. Only selected fields are mirrored, not the whole body.

A call to a weather tool carries headers like these:

```http
MCP-Protocol-Version: 2026-07-28
Mcp-Method: tools/call
Mcp-Name: get_weather
```

`Mcp-Method` mirrors `method` on all requests. `Mcp-Name` mirrors `params.name` or `params.uri` on `tools/call`, `resources/read` and `prompts/get` requests. Her routing rules can key on those headers.